Pub quizzes generated by a trivia-night app started arriving with broken answer keys the week its developer moved to the Claude model with the lowest token price. Hosts now regenerate rounds and hand out free drinks to settle disputes.

The price list was the wrong yardstick. Claude API spend is optimized as cost per completed task, not cost per token, and here a completed task is a quiz round that a host can actually use. A failed round from the cheap model is paid for three times: its tokens are billed anyway, the retry is billed next, and the failure has a downstream cost, in this case the drinks and the host's time. The developer should add all three for each candidate model and divide by the number of usable rounds. The model with the lower result is the cheaper one, whatever its per-token rate.